**`Unwrap(rawBody, r.Header)`: arguments and return values (Anthropic Go SDK, beta)**

`client.Beta.Webhooks.Unwrap` takes two arguments in a Go handler for Claude Managed Agents webhooks: the raw request body and the request headers. It returns two values, an event and an error. Between input and output, the method verifies the webhook's signature with `ANTHROPIC_WEBHOOK_SIGNING_KEY` and parses the payload, so verification and parsing happen in the same call.

```go
// rawBody is the raw request body; r is the incoming request
event, err := client.Beta.Webhooks.Unwrap(rawBody, r.Header)
```